**Question:** I'm writing one query-string helper for all our Claude Compliance API calls, Safety Cases included. Can a single naming rule cover the filters and the paging?

**Answer:** Not quite, because there is one exception and paging varies. These are the conventions:

- Range filters, which bound a value such as a timestamp, use dot notation: `created_at.gte`.
- Array filters, which take several values, end in `[]`: `activity_types[]`.
- Pagination parameters are `after_id`, `before_id`, or `page`, depending on the endpoint.

The Safety Cases API breaks the first rule: its range filters use brackets, as in `updated_at[gte]`. Give your helper a switch for that API, and let each endpoint declare its own pagination parameter. A name that the endpoint doesn't define returns a 400 `invalid_request_error`.